A litigator hears that his firm is bringing in AI software and asks whether it is meant to make his decisions for him. For Legora, whose platform uses Claude throughout, the stated aim is different. CEO Max Junestrand put it this way in Anthropic's customer story: "We're helping lawyers reduce the workload attached to some specific tasks, enabling them to review and research with precision, draft smarter, and collaborate seamlessly." The claim covers some specific tasks, not all legal work. Anthropic's story describes the approach as supporting legal professionals by eliminating friction in routine tasks rather than by replacing their judgment, so that lawyers can focus on strategy and client advocacy. It says Legora builds systems that enhance lawyers' capabilities while preserving their central role in legal practice.